A thermostat variable and a Claude API sampling setting can share a name, so a text search alone does not say which lines to edit when moving the `anthropic` Python SDK from 0.x to 1.x. What decides it is whether the value ends up in an Anthropic SDK call, either as a keyword argument or as a quoted key in a dict. Only those uses involve the sampling parameters that 1.x removed: `temperature`, `top_p` and `top_k`.